**I'm new to this and a little nervous. If Claude calls propose_create_campaign through the Toffu plugin, a campaign gets created in my ad account right away, doesn't it?**

It doesn't. In Toffu, the marketing plugin on the Claude marketplace, the tools whose names begin with propose_ store the change and return a preview, and the listing says of that step: "Nothing reaches the ad account." This applies to the whole propose_* family, which includes propose_change, propose_create_campaign, propose_update_ad_set and propose_write, among others. The stored change is called a proposal. It takes effect only through a separate call to apply_change or apply_write, which the client makes after showing the user the preview.